`tool_runner`, reached through `client.beta.messages` in Claude's Python SDK, builds the beta helper that automates tool calls. In this streaming program it sends "What is 15 + 27?" to `claude-opus-5-6` with a previously defined `calculate_sum` tool, prints every event and each turn's final message, and finishes with `print(runner.until_done())`.

```python
client = anthropic.Anthropic()
runner = client.beta.messages.tool_runner(
    model="claude-opus-5-6",
    max_tokens=1024,
    tools=[calculate_sum],
    messages=[{"role": "user", "content": "What is 15 + 27?"}],
    stream=True,
)

for message_stream in runner:
    for event in message_stream:
        print("event:", event)
    print("message:", message_stream.get_final_message())

print(runner.until_done())
```